# FAQ: moving to unified Claude on Pro, Max, and Ultra plans

**What changes when my account moves?**
Chat and Claude Cowork become one conversation. This is called the unified Claude experience, and it means you no longer decide between the two before you begin a task.

**Which setting do I turn on?**
None. Pro, Max, and Ultra plans have no settings to enable for the unified experience.

**How do I know whether my account has moved?**
Open Claude and look at the message box. Seeing both **Chat** and **Cowork** as options tells you that the unified experience isn't enabled for your account yet.

**What do I do until then?**
Use chat and Cowork separately, as two distinct options. That arrangement goes by the label Cowork (Legacy), and the guide Get started with Cowork (Legacy) explains how to start a Cowork session in it.

**Will I lose my existing work?**
No. Your chats, tasks, projects, and settings come with you when the account moves.

**Can I return to separate options if I prefer them?**
Not on these plans. After a Pro, Max, or Ultra account is in the unified experience, there is no switching back to separate **Chat** and **Cowork** options.

**Do these answers hold for Team and Enterprise plans?**
They describe Pro, Max, and Ultra only. Team and Enterprise plans have the unified experience where **Chat and Cowork unified** is turned on.